**I logged in to Claude Code with my Team account a while back, but these days I run sessions on an API key. The built-in guard for mods is still on because the login is saved, right?**

Not on account of the login. The built-in guard, which limits what a non-organization mod's approval of a tool call can override, loads by default under any of three conditions: managed settings exist, a `managed-mcp.json` file exists, or a Team or Enterprise `/login` is the session's credential.

The third condition depends on the credential the session is really using. A session running on an API key, or on a long-lived `CLAUDE_CODE_OAUTH_TOKEN`, isn't using that login, even though the login is stored. In your case the default loading depends on whether you have managed settings or a `managed-mcp.json` file.